**`--user` and `x-amz-security-token` for List Review Notices on AWS**

In the Claude Platform on AWS curl command for the beta List Review Notices endpoint (`GET /v1/compliance/review/notices`), `--user` carries the AWS access key ID and secret access key, joined by a colon. The header `x-amz-security-token` carries the AWS session token separately.

```bash
--user "$AWS_ACCESS_KEY_ID:$AWS_SECRET_ACCESS_KEY" \
-H "x-amz-security-token: $AWS_SESSION_TOKEN"
```

Both appear next to the `--aws-sigv4` option that signs the request. The endpoint itself lists the compliance review notices that Anthropic sends to organizations.